A newly appointed tenant administrator at a county government, Theo, has been told he can check recent Claude for Government usage across all of the county's organizations. He signs in to the tenant admin portal, looks along the tabs, and finds nothing for usage reporting.

The tab he is looking for is **Analytics**, a page of the tenant admin portal that is currently in beta. When a tenant administrator doesn't see the Analytics tab, the step to take is to contact their Anthropic representative.

Once Theo can open the tab, he doesn't need to pick dates to get a first look. The Claude for Government tenant Analytics page loads the last 30 days when it opens, which answers his manager's question about roughly the past month.